**Could I build a prompt history for our Claude Console app out of Compliance API activity events?**

The data for that isn't there. The Compliance API's Activity Feed records resource events, such as authentication, file uploads, and administrative actions, and it omits prompt and response text. Switching endpoints won't help for this workload. For Claude Console workloads, and for Claude API workloads authenticated with an API key, the Compliance API exposes no message content. One exception exists: flagged messages that the Safety Cases API returns. The chat, message, and file endpoints that do return message bodies serve Claude Enterprise content only.